A pub-quiz hosting app on `claude-sonnet-5-6` changes its rules between rounds by adding system-role entries to the conversation. Its developer is curious whether the platform keeps those entries somewhere, like saved settings that would need clearing after quiz night.

It does not. Mid-conversation system messages are a request-shape capability of the Messages API: a `role: "system"` message placed in `messages` where an instruction starts to apply. They travel through the standard inference path, and nothing is stored server-side after the response. The round rules therefore live in the `messages` array that the app sends, with no server-side record to clean up.

The feature is also eligible for zero data retention (ZDR). That eligibility has one condition attached, which is that restrictions apply to Covered Models.